**What kinds of code trip the security-guidance plugin's per-edit warning?**

*I got one after Claude touched a GitHub Actions file, which surprised me. What else is on the list?*

The per-edit check in Claude Code's security-guidance plugin matches the content Claude writes to a file against known risky patterns. Example categories include:

- **Dynamic code execution:** `eval(`, `new Function`, `os.system`, `child_process.exec`
- **Unsafe deserialization:** `pickle`
- **DOM injection:** `dangerouslySetInnerHTML`, `.innerHTML =`, `document.write`
- **Workflow files:** edits under `.github/workflows/`

Your warning came from the last category. Edits in `.github/workflows/` are flagged because those files can grant repository-level permissions. Treat these categories as examples of what the check covers and not as a complete inventory.